**A bird-survey report with an untested ending**

Volunteers upload sighting counts, and a conservation group's tool has Claude compile a seasonal report. A status line shows how the work is going and clears only when the finished report arrives. During review, a colleague asks what volunteers would see if the finished report never came.

The status line is fed by progress updates, blocks in Claude's thinking feature that are written by the models that support them. A Claude API response can stop early, and handling that case is a documented part of working with progress updates, alongside where the blocks sit and how they stream.

The developer adds a second exit path that follows the documented handling for responses that stop early, so the code no longer assumes that every run completes. A test that simulates an early stop goes into the suite next to the normal run.